An inference geography on Claude Platform on AWS is the area in which model inference is allowed to run, and the choice affects price. With US, inference stays within US data centers and a 1.1x pricing multiplier applies. With Global, standard pricing applies and inference can be routed to any Anthropic-operated data center in the world. A request selects one through the `inference_geo` parameter, supported on Claude 4.6 and later models.